A TextContent block, meaning an item with `"type": "text"` in a result's `content` field, serves as the backwards-compatible copy of structured output in the Model Context Protocol (MCP), specification version 2026-07-28. A tool that returns a value in `structuredContent` SHOULD also serialize that JSON and return it as the block's text.

```json
{
  "content": [
    {
      "type": "text",
      "text": "{\"temperature\": 22.5, \"conditions\": \"Partly cloudy\", \"humidity\": 65}"
    }
  ],
  "structuredContent": { "temperature": 22.5, "conditions": "Partly cloudy", "humidity": 65 }
}
```